At two in the morning, Tomás is paged because every job that trades its identity token with Anthropic through one issuer has begun failing at once. Several different rules are affected, and nobody edited any of them.

One thing to check is whether the shared federation issuer has been archived. The `anthropic_federation_issuers` data source in the Anthropic Terraform provider exposes `archived_at`, a read-only String, on each item. If `archived_at` is set, all rules referencing that issuer reject token exchange, which would account for many rules failing together.

Archived issuers are left out by default, so Tomás has to ask for them with `include_archived`:

```hcl
data "anthropic_federation_issuers" "with_archived" {
  include_archived = true
}

output "archived" {
  value = { for i in data.anthropic_federation_issuers.with_archived.items : i.id => i.archived_at }
}
```